A field-service company lets technicians video-call head office from remote job sites where the signal often drops. Its developer wants the page to tell a temporary interruption apart from a call that is over.

The Zoom plugin's Embed Meetings guide, in Anthropic's knowledge-work-plugins repository, tracks meeting status with the Zoom Meeting SDK event `connection-change`. A listener is registered with `client.on()`, and its payload has a `state`. The example handles three values: `'Connected'`, `'Reconnecting'` and `'Closed'`, which it treats as the meeting having ended.

```javascript
client.on('connection-change', (payload) => {
  const { state } = payload;
  switch (state) {
    case 'Connected':
      console.log('Connected to meeting');
      break;
    case 'Reconnecting':
      console.log('Reconnecting...');
      break;
    case 'Closed':
      console.log('Meeting ended');
      handleMeetingEnd();
      break;
  }
});
```

Because each state has its own branch, only `'Closed'` triggers `handleMeetingEnd()`, while `'Reconnecting'` just logs a message.